Three commits sit unpushed on your laptop, the repo on GitHub has the Claude GitHub App installed, and Claude, working in a cloud VM, can't see that work. This is how a Claude Code cloud session launched from the terminal behaves: its starting point is the GitHub remote of the current directory, at the branch you're on, with no copy of your checkout. Uncommitted edits are missing for the same reason, so push before starting. An upload of the local repository happens instead only for a repo that lacks a git remote or lacks the app.